A nightly job that hands work to Claude Managed Agents (beta) might run hundreds of times, yet it needs its agent created only once. Agents are persistent, so building a fresh one at the top of every run is the wrong pattern. The job should refer to the existing agent by its stored agent ID. In Rust, that means `client.beta().agents().create(params)` stays out of the per-run code path, while the saved ID is what each run passes along.